A ferry operator's booking assistant asks the company's Go program for the next departure. The program produces a plain string, and the developer tries to assign that string directly as the body of the reply, which does not match the field's type.

For Claude Managed Agents (beta), the Anthropic Go SDK models the `Content` of a custom tool result (the reply to a tool that the application runs) as a slice of `anthropic.BetaManagedAgentsUserCustomToolResultEventParamsContentUnion`. Text is wrapped in the `OfText` variant, which points to an `anthropic.BetaManagedAgentsTextBlockParam`:

```go
content := []anthropic.BetaManagedAgentsUserCustomToolResultEventParamsContentUnion{{
    OfText: &anthropic.BetaManagedAgentsTextBlockParam{Text: "Next departure: 14:20."},
}}
```

This slice becomes the `Content` of `anthropic.BetaManagedAgentsUserCustomToolResultEventParams`, beside `CustomToolUseID`. The permission rule still applies before anything is sent: the event's `evaluated_permission` is checked, an `ask` is confirmed before the tool runs, and a `deny` gets no run and no reply.